Printing what one Claude API request cost takes five multiplications and a division by one million, since prices are quoted per million tokens. This Python SDK example uses Claude Opus 5.5 list prices, which must be changed for another model, and substitutes 0 for absent cache fields. Every count comes from `response.usage`.

```python
import anthropic

INPUT_PER_MTOK = 4.00
CACHE_READ_PER_MTOK = 0.20  # multiplier differs by model
OUTPUT_PER_MTOK = 20.00

client = anthropic.Anthropic()
response = client.messages.create(
    model="claude-opus-5-5",
    max_tokens=1024,
    messages=[{"role": "user", "content": "Name three prime numbers."}],
)
usage = response.usage
cache_writes = usage.cache_creation
writes_1h = cache_writes.ephemeral_1h_input_tokens if cache_writes else 0
writes_5m = cache_writes.ephemeral_5m_input_tokens if cache_writes else 0
cost = (
    usage.input_tokens * INPUT_PER_MTOK
    + writes_1h * INPUT_PER_MTOK * 2.0
    + writes_5m * INPUT_PER_MTOK * 1.25
    + (usage.cache_read_input_tokens or 0) * CACHE_READ_PER_MTOK
    + usage.output_tokens * OUTPUT_PER_MTOK
) / 1_000_000
print(f"Request cost: ${cost:.6f}")
```